**`agent.custom_tool_use` in Claude Managed Agents**

`agent.custom_tool_use` is the event by which a custom tool call reaches the client in Claude Managed Agents, Anthropic's hosted agent service. Custom tools are distinct from the prebuilt toolset `agent_toolset_20260401`, which includes `bash`, `read` and `write`. The client's runtime code, which reads the session's event stream, has to handle each `agent.custom_tool_use` event that it receives.